**Writing the ticket for Claude Opus 5.5 → Claude Opus 5.6 on our Messages API chatbot. What belongs under "no change" and what under "verify first"?**

Under "no change", put pricing and two groups of settings. Claude Opus 5.6 has the same prices as Claude Opus 5.5, and your thinking and tool choice settings carry over.

Under "verify first", list two checks. One is the data retention requirement that Claude Opus 5.6 has. The other is whether your chatbot edits earlier turns of the conversation: when you send thinking blocks back to Claude Opus 5.6, earlier turns must stay unchanged. Breaking either rule can return a 400 error, even though the same request worked on Claude Opus 5.5.